Vulcan Technologies is a startup from Y Combinator's S25 batch. Anthropic's November 2025 article "How three YC startups built their companies with Claude Code" reported that Vulcan was using Claude Code, Anthropic's agentic coding tool, to tackle regulatory complexity for the government and industry. It was one of three companies profiled in the piece, alongside HumanLayer and Ambral.